**Constant "I hit API rate limits" messages in Claude Tag**

When Claude Tag's "I hit API rate limits" message recurs constantly across Slack channels, the organization's sustained traffic is above its rate limits. An admin can respond in two ways: stagger heavy use, or contact the organization's account team about limits. The admin here is whoever manages the organization's Claude account at claude.ai, who often isn't the Slack administrator.